**Finding organization IDs without a successful response**

Hannah's first attempt at a tenant-wide usage report failed because it covered too many organizations. She knows she must now list specific ones, but she has no successful response to copy identifiers from, and she is about to email every office to ask for theirs.

The emails aren't needed for active organizations. In Claude for Government, the **Organizations** page in the tenant admin portal shows each active organization's ID.

Hannah is using a tenant usage key, a beta key that reads usage and estimated cost across the tenant's organizations through the Analytics API. Her error, a 400 with the code `too_many_organizations`, appears when a request covers more than 500 organizations. She opens the **Organizations** page, copies the IDs she needs, and sends up to 100 of them in `organization_ids[]`. The response then covers only those organizations, and any she doesn't name are left out without an error.